A data engineer interested in privacy-preserving analytics has read a short summary of how Anthropic studies product usage and finds it too thin. He wants to see how the system is built and how its privacy was measured.

The place to look is Anthropic's research paper on Clio, the system Anthropic uses for aggregated, privacy-preserving analysis of trends and behaviors. The paper gives detailed information on Clio's architecture and on Anthropic's privacy evaluations of it, which covers both of his questions.

The same paper also describes the different version of Clio that Anthropic uses to improve its safety systems. He should keep the two apart in his notes. Research and aggregate-usage runs anonymize information and report only broad patterns, while results from safety-focused runs can be linked back to individual accounts and are viewable only by a small number of authorized staff.